Retrying a failed job makes the developer of a library-acquisitions tool nervous. The job opens a Claude agent conversation with six starter messages, the fourth one was malformed, and she fears that a second attempt will leave the first three messages processed twice.

Claude Managed Agents rules out that partial state. A session is a stateful interaction with a pre-created agent, and its create call accepts opening events in the `initial_events` array. Validation of that array is all-or-nothing. When any one event fails, the platform rejects the whole request and creates no session, so the three valid messages ahead of the bad one have no session to belong to.

The retry is therefore simple. She corrects the fourth event and sends the create request again with all six events, not only the repaired one.